**Q: In the Claude Code Action example for first-time contributors, Claude is told who opened the pull request, right?**

That's correct. The example prompt in the external contributor review workflow, from the solutions guide in `anthropics/claude-code-action`, starts with three context lines: the repository, the pull request number and the contributor's GitHub username. The following sentence of the prompt repeats the username.

```yaml
prompt: |
  REPO: ${{ github.repository }}
  PR NUMBER: ${{ github.event.pull_request.number }}
  CONTRIBUTOR: ${{ github.event.pull_request.user.login }}

  This is a first-time contribution from @${{ github.event.pull_request.user.login }}.
```

The `CONTRIBUTOR` line takes its value from `github.event.pull_request.user.login`. Keep in mind the guide's warning that this workflow, as written, doesn't run Claude on pull requests from forks.